Team leads at a translation agency keep asking who still hasn't joined the company's Claude organization. The developer has been tracking this in a hand-updated spreadsheet that drifts out of date.

The Claude Enterprise Admin API holds that list already. `GET /v1/organizations/invites` returns the organization's invites, most recent first, across the `pending`, `accepted` and `expired` states. It requires an Enterprise Admin API key with the `read:members` scope. In the Python SDK:

```python
client = anthropic.Anthropic()

invites = client.organization.invites.list(limit=20)

for invite in invites:
    print(f"{invite.id}: {invite.email} ({invite.status})")
```

To narrow the result, pass the `statuses[]` parameter once for each wanted state. `statuses[]=pending` lists only the outstanding invitations. Sending both `statuses[]=pending` and `statuses[]=expired` covers open invitations and those that lapsed, which together can replace the spreadsheet.